**SandboxAQ and Large Quantitative Models in the Claude marketplace**

SandboxAQ is one of the plugins listed in the Claude marketplace, at claude.com/marketplace/plugins/sandboxaq. Its tagline is "Large Quantitative Models for scientific discovery", and the listing carries an "Add to Claude" link for adding the plugin to Claude.

The term in that tagline, Large Quantitative Model, is abbreviated LQM. As SandboxAQ's listing describes them, LQMs join two techniques: physics-based simulation and machine learning. The listing gives the purpose of this combination as accelerating work in two fields, drug discovery and materials innovation.

An LQM is not the same thing as a large language model, and the listing treats the two as separate pieces that are now connected. In its words, "Now, LQMs are accessible through large language models." The language model is the route of access, while the LQMs supply the simulation and machine learning aimed at scientific problems.

Researchers are the users that the listing names. It says that they can access frontier scientific AI in natural language, and that in doing so they move faster from hypothesis to breakthrough. Both the acceleration of discovery and the faster path from hypothesis to breakthrough are claims made in the SandboxAQ marketplace listing.